**Q: I've been mapping out `anthropic_beta_claude_tag_slack_workspaces`. My understanding is that `slack_grid_channel.slack` uses Slack's native IDs for both the channel and its workspace. Correct?**

Correct. In this data source of the Anthropic Terraform provider, the `slack_grid_channel.slack` object has two read-only strings, and both are Slack's own identifiers. The first, `channel_id`, identifies the channel and starts with `C` or `G`, such as `C0456EFGH`. The second, `workspace_id`, identifies the workspace the channel is in and starts with `T`, such as `T0123ABCD`. These two fields appear in the same form under `items.sources.environment_id`, `items.sources.guest_policy` and `items.sources.instructions`, the attributes that name the settings levels behind those three settings.